**Installing the Anthropic Rust SDK for OpenTelemetry**

`opentelemetry-0_33` is the Cargo feature to enable on the `anthropic` crate, the Anthropic Rust SDK, when setting up OpenTelemetry tracing:

```bash
cargo add anthropic --features opentelemetry-0_33
```

If the application doesn't use the OpenTelemetry SDK yet, install it with a console exporter, which prints spans (records of traced operations). These crates use version 0.33 to match the feature name:

```bash
cargo add opentelemetry@0.33 opentelemetry_sdk@0.33 opentelemetry-stdout@0.33
```